Taking a tool away after the first user turn requires only one appended message in Python, with `tools` left exactly as declared. Prior turns remain byte-identical, which preserves prompt cache hits. The appended system message names `get_weather` by reference in a `tool_removal` block. Because this Claude feature, mid-conversation tool changes, is in beta, the request goes through `client.beta.messages.create` with the `inline-tools-2026-09-15` header in `betas`.

```python
client = anthropic.Anthropic()

tools = [{
    "name": "get_weather",
    "description": "Get the current weather for a location.",
    "input_schema": {
        "type": "object",
        "properties": {"location": {"type": "string"}},
        "required": ["location"],
    },
}]

messages = [{"role": "user", "content": "Say OK."}]
messages.append({
    "role": "system",
    "content": [{
        "type": "tool_removal",
        "tool": {"type": "tool_reference", "name": "get_weather"},
    }],
})

response = client.beta.messages.create(
    model="claude-opus-5-6",
    max_tokens=1024,
    betas=["inline-tools-2026-09-15"],
    tools=tools,
    messages=messages,
)
```